**Q: First time calling the Claude Enterprise member endpoints from cURL. What credential do I need, and which headers?**

You need an Enterprise Admin API key, and it must hold the scope that matches the request. A scope is a permission on the key. Listing members of a Claude Enterprise (claude.ai) organization with `GET /v1/organizations/users`, for example, calls for `read:members`, while removing one calls for `write:members`.

In cURL, send two headers. The key goes in `x-api-key`, and the API version goes in `anthropic-version`. If you use the SDK or the `ant` CLI instead, both are sent for you. This Python SDK example reads the key from the `ANTHROPIC_API_KEY` environment variable:

```python
client = anthropic.Anthropic()

users = client.organization.users.list(limit=20)

for user in users:
    print(f"{user.id}: {user.email} ({user.role})")
```